**If we create a separate key for each of our linked organizations, do we get more Compliance API throughput?**

Extra keys add nothing. Anthropic's Compliance API allows 600 requests per minute for each parent organization, and that one budget is shared across every key, every linked organization and every `/v1/compliance/*` endpoint. Your Activity Feed reader and your other Compliance API jobs all draw from it, so plan their combined request rate. Session transcripts have a further wrinkle: the remote session endpoints carry a second request budget on top of the shared limit, while the local session endpoints do not. Handle `429 Too Many Requests` responses in each client.